**Matching MCP webhook lifetimes to the subscriber**

A coding agent that watches one CI run needs its webhook only briefly, and an MCP server built solely for subscribers like that can reasonably limit grants to somewhere between minutes and an hour. A subscription meant to last beyond about a day calls for different handling. Past that point the saving in refresh traffic is close to zero while the retention burden keeps growing. The MCP Events Extension (SEP-3415, created 2026-10-05) therefore advises modelling it as a no-expiry request, sent to `events/subscribe` as `ttlMs: null`, instead of a huge finite number.